**`max_wait_seconds`: can it be `0.5`? Or two days?**

Both are out of range. On the Claude API's wait tool, which Claude calls to wait for an async tool's result, `max_wait_seconds` is an integer number of seconds from `1` to `86400`, so 24 hours is the ceiling. It describes the longest that a single wait can last, and you can omit it. This entry sets one hour:

```json
{ "type": "wait_20261101", "name": "wait", "max_wait_seconds": 3600 }
```

The API passes the value along to Claude and doesn't enforce it. Applying the limit is your application's job.